If a flagged agent shouldn't keep working while its repair is pending, Claude Managed Agents risk detection offers a way to stop it first. Every running session stops, and no new session can start. The cost is lasting: the sandbox of each of the agent's sessions is ended and stays gone after the agent resumes. The control that does all this is **Pause agent**, on the page with the agent's findings.